**When sentence chunking fits a document poorly**

Some documents don't divide well into sentences. If such a document is sent to the Claude API as plain text with citations enabled, it still gets chunked into sentences automatically, and those sentences become the units that Claude cites. The fix is to change the document type. Send it as a custom content document, using a source of `"type": "content"`, and supply chunks that suit the material. Optimizing for documents that handle sentence chunking poorly is one of the purposes of this type.